A freelance illustrator has a folder of screenshots from websites she loves and a clear idea of how she wants to present herself, but she cannot translate either into a working site. Her attempts to describe the look to a template builder keep ending in something that resembles everyone else's page.

Claude fits this job because its vision and coding abilities work together. It can look at uploaded images, read a written description, and turn both into a working web interface. Paired with her resume and past projects, Claude can create a portfolio site that reflects her professional narrative as well as her preferred design style. She uploads the resume, the project files and the screenshots, describes the style she wants in her own words, and asks Claude to build the portfolio from those materials.